**How do sharing options work for Skills in Claude Code? Is there an upload step like on the API?**

There's no API upload. A custom Skill in Claude Code is a directory containing a `SKILL.md` file, and Claude discovers and uses it automatically. Its location sets its scope:

| Scope | Location |
|---|---|
| Personal | `~/.claude/skills/` |
| Project-based | `.claude/skills/` |

Something you want just for yourself belongs in the personal path, while a Skill tied to one codebase belongs in the project path. Skills can also be shared through Claude Code plugins. All of this is separate from claude.ai and the Claude API, so a Skill placed in either folder isn't available on those surfaces.